**Same status, same type, no code: header or field?**

Status 400, type `invalid_request_error` and an absent error code can describe more than one linked billing mistake on the Claude API. When the request specifies who pays, check two things. First, confirm that the beta header `user-profiles-billing-2026-10-01` is attached, and add it if not, because linked billing is a beta feature of Claude Platform. Second, look for a field that was left out or given an invalid value, and fix it. Both checks concern the `billing_policy` that the request sends.